After a release renamed several settings, a product manager finds that the help pages still describe the old screens. A developer on her team is building a new feature that has no guide yet, and the table of contents has grown tangled over time. She wonders whether a single plugin for Claude suits all three jobs.

The Promptless listing on the Claude marketplace names exactly these cases. It calls the plugin "Perfect for fixing outdated pages after a product change, drafting new content alongside the code it documents, or reorganizing sections as your product grows." The listing also says that, with Promptless connected, Claude can search every page, read and edit content directly, and ship changes. Her stale pages match the first use, the missing guide matches the second, and the tangled structure matches the third.